**Q: Bare minimum fields for an MCP tool definition?**

Two: `name` and `inputSchema`. In the Model Context Protocol (MCP) 2026-07-28 schema, the `Tool` interface requires a string `name` and an `inputSchema`, the JSON Schema object that describes the tool's parameters. The other six fields are optional:

- `title`, a string
- `description`, a string
- `icons`, an array of `Icon` objects
- `outputSchema`, a JSON Schema for the tool's structured output
- `annotations`, a `ToolAnnotations` object
- `_meta`, a `MetaObject`

So this definition is complete even without a description:

```json
{
  "name": "get_current_time",
  "inputSchema": {
    "type": "object",
    "additionalProperties": false
  }
}
```